**Egress section: hosts for web search in Claude Desktop on 3P**

The **Egress** section of the in-app configuration window in Claude Desktop on third-party (3P) lists the hosts that web search needs in a perimeter firewall and proxy. Provider-side search requires no host beyond the inference endpoint. The built-in `websearch` server requires the host of its search provider: `api.search.brave.com`, `api.tavily.com`, `api.exa.ai`, or the host of `customUrl`, the address of the organization's own search server. Image search with Brave also needs `imgs.search.brave.com`.